**Q: Reviewing a pull request that sets `tool_choice` to `none` in a Claude Messages API call. Never seen that value. Typo, or legit?**

It's legitimate. Anthropic added the `none` option to the `tool_choice` parameter on February 27, 2025, and its effect was to prevent Claude from calling any tools in that request.

A related change arrived the same day and may matter for your review. From that date, a request that included `tool_use` and `tool_result` blocks no longer had to provide any `tools`. If the same pull request sends a history containing those blocks without tool definitions, that omission is covered by the February 27, 2025 update as well.